**`graph_client_id` in a Claude for Outlook deployment**

`graph_client_id` is the value through which an admin gives the setup wizard the client ID of the organization's own Microsoft Entra application when deploying Claude for Outlook. It serves organizations whose policy does not permit consenting to a third-party multi-tenant application. The application is registered as single-tenant and has the same delegated Microsoft Graph permissions that Claude for Outlook otherwise needs: `Mail.ReadWrite`, `Calendars.Read`, `User.Read`, and `offline_access`.